Yesterday a developer at a veterinary clinic chain created a private connection to the appointment server. Today, while configuring an agent, she opens the list of available servers and the new connection is missing.

With MCP tunnels on Claude Platform, which are in research preview, the agent MCP server picker shows a tunnel only when two conditions hold. The tunnel has to belong to the same workspace as the session, and it needs at least one active certificate.

That leaves her two things to check. If the tunnel has no active certificate, registering a CA certificate for it is the fix. If the session was started in a different workspace, she should open the session in the workspace where the tunnel was created. A tunnel that meets only one of the two conditions stays out of the picker.